How much control do you need over the user interface? Do you host your own agent experience? What constraints come from your deployment and your Content Security Policy (CSP)? These three questions are the basis for deciding whether to integrate Zoom Cobrowse by content delivery network (CDN) or by npm. They restate the selection criteria on the "Distribution Methods" page of the Cobrowse SDK skill, part of the partner-built Zoom plugin in the anthropics/knowledge-work-plugins repository on GitHub.